Missing `round()` and `sqrt()`, no `math` module, and a single accepted spelling for exponentiation led agents to ask for a more capable tool. The mortgage task's agent wanted `round()` and basic modules like `math`. The quadratic task's agent wanted `sqrt()`, `sin()` and `cos()`, plus more than one syntax style for common operations. These functional suggestions target the example `calculator` and appear in the Feedback of the Claude Cookbook's "Tool evaluation" sample report (September 2025, agent model `claude-sonnet-4-6` in the recipe's code).